Moving to a new Android phone leaves behind whatever you typed or tallied in a widget that Claude built for you. The reason is local storage: entries stay on the original device, with no syncing and no copy in backups. Deleting the widget, or deleting its artifact, wipes those entries too. This is how data works for Claude-made home screen widgets in the Claude app for Android, a beta feature for Pro, Max, and Ultra subscribers.